**Q: Desktop cleanup is taking a while. Do I have to sit and wait, or can I use Claude for something else?**

You can keep working. Organizing a full desktop takes some time, so start another task from the sidebar in Claude Desktop while the first one runs. To know when the organizing task wants your input, glance at its entry in the sidebar: the dot or icon beside it changes when it needs attention. Leave the Claude Desktop app open throughout, because Claude reads and writes your local files through it.